**What to have ready before applying**

Before a planning meeting, the infrastructure lead of a podcast editing service wants a checklist: what must exist before the company can offer networks control over the storage of their retained Claude prompts and responses on Amazon Bedrock?

The company would become an Enterprise Frontier Safeguards (EFS) platform, and five things come first:

- An AWS account for customers' traffic. It must not have EFS for the company's own traffic, and it must not have zero data retention.
- An AWS role whose permissions include `sts:GetWebIdentityToken` and `sts:TagGetWebIdentityToken`.
- AWS CLI at version 2.42.0 or newer.
- An Anthropic organization, with the `ant` CLI signed in as an Organization Admin.
- Permission to apply as a platform, given by both the Anthropic account team and the AWS account team.